**I've only ever made single calls to Claude. What does the skeleton of an agent with tools look like in Python?**

It is a loop that keeps calling the Claude API and checks why each response stopped. The Claude Cookbook tutorial on programmatic tool calling (published November 24, 2025) writes its traditional tool calling baseline this way, in a function named `run_agent_without_ptc(user_message)`. The function adds the user's message to a `messages` list, enters `while True`, and branches on `response.stop_reason`. Here `tools` holds the tool definitions and `MODEL` is `"claude-sonnet-4-6"`.

```python
def run_agent_without_ptc(user_message):
    messages.append({"role": "user", "content": user_message})
    while True:
        response = client.beta.messages.create(
            model=MODEL,
            max_tokens=4000,
            tools=tools,
            messages=messages,
            betas=["advanced-tool-use-2025-11-20"],
        )
        if response.stop_reason == "end_turn":
            ...  # return the final text
        if response.stop_reason == "tool_use":
            ...  # run tools, append results
        else:
            ...  # unexpected stop reason: return
```